**Hooks in Claude Desktop SSH remote sessions**

Hooks are commands that the Claude Code engine runs on the SSH host during a Claude Desktop SSH remote session. They can alert the user about three events in a turn (Claude's work until it finishes responding): the turn is waiting at a permission prompt, it has finished, or it has failed with an API error. The hooks also run while Claude Desktop is disconnected from the host.